Android Dynamic Feature Modules are not supported with the Zoom SDK, and the SDK Size Optimization guide in the Zoom plugin for Claude reports that Zoom has confirmed this. The guide lists them among the size-reduction approaches that do not work. Resource linking errors occur, and `Resources$NotFoundException` is thrown at runtime. Workarounds from the community exist, but the guide says they are unsupported and may break.